An engineer on a recipe-planning app has an agent that checks with a second model several times per session. He wants repeated input to be cached on those calls and spends an afternoon hunting for the switch that turns it on.

No such switch exists, because none is needed. In Claude Managed Agents (beta), the advisor is a model that the session's primary thread consults for guidance, and prompt caching on its side happens automatically. An enabled `advisor` setting has exactly two fields, `type` and `model`:

```json
{
  "multiagent": {
    "type": "multiagent_20261001",
    "advisor": {"type": "enabled", "model": "claude-opus-5-6"}
  }
}
```

The advisor also exists as a server tool on the Messages API, but the Managed Agents setting differs from it and has no `caching` field. He can leave the configuration as it is. Advisor models and this `multiagent` type are not available on Amazon Bedrock.